**Q: In a Claude Code `ElicitationResult` hook, aren't `cancel` and `decline` basically the same? I've been returning `cancel` to drop what the user typed.**

They aren't interchangeable. `ElicitationResult` hooks run after a user answers an MCP server's request for input. Returning `"action": "cancel"` in `hookSpecificOutput` cancels the request, and the MCP server receives `cancel`. If your goal is to withhold the values the user submitted, return `"decline"` instead, which sends the server `decline` without the user's values:

```json
{
  "hookSpecificOutput": {
    "hookEventName": "ElicitationResult",
    "action": "decline"
  }
}
```

Keep `cancel` for cases where the server should be told that the request was cancelled, and exit with code 0 when printing either output.